During code review at a solar-installer quoting tool, two C# developers disagree. One left the `Thinking` property unset on Claude Opus 5.6 calls, believing that keeps replies snappy. The other set its type to `"adaptive"` and thinks that makes quotes more careful.

Both requests behave the same way. On Claude Opus 5.6, adaptive thinking is on whether `thinking` (`Thinking` in C# and Go) is omitted or set to `"adaptive"`. The setting that changes how much the model thinks is `output_config.effort`, which takes `low`, `medium`, `high`, `xhigh` or `max` and defaults to `medium`.

```json
{
  "model": "claude-opus-5-6",
  "max_tokens": 16000,
  "output_config": { "effort": "high" },
  "messages": [{ "role": "user", "content": "..." }]
}
```

The first developer gets less thinking by lowering effort to `low`. The second gets more by raising it above the default.